**Case Walkthrough: An Ambiguous Identity Compromise at eSentire**

Identity compromises were the largest category of escalated incident at eSentire, a managed detection and response provider whose Atlas platform investigates threats with Claude Opus 4.6. According to the eSentire case study on claude.com, 12 months of production produced nearly 10,000 escalated incidents at more than 1,400 customers. Of these, 36% were identity compromises detected and remediated before attackers accessed business data. Another 31% were blocked before execution, 18% were attempts that failed, and 14% were device compromises where the security operations center detected activity, isolated the host, and drove remediation.

*The difficulty.* Some identity cases are ambiguous because the attacker's activity overlaps with what the legitimate user normally does.

*The evidence.* Before making a judgment call, the agent must weigh four things:

1. timing
2. geography
3. user agent strings
4. email forwarding rules

*The standard reached.* The case study reports that Claude Opus 4.6 consistently handles these cases at a level that matches eSentire's best human investigators. It also has to reason effectively across 3,600+ distinct investigation workflows, which span every major EDR (endpoint detection and response), SIEM (security information and event management), and identity platform.

*The handoff.* When a finding is critical, a senior analyst reviews it and acts on it, as eSentire does for every critical finding. This review supplies a layer of trust that automation alone doesn't provide. The AI performs deep analysis on each signal, and the human team concentrates on engaging customers, deciding on containment, and setting remediation strategy.